When Marta asks a chatbot to recommend cycling tour operators in her region, her company never appears in the answer. She wants the business to show up there as well as in ordinary search results. The Revnu connector lets Claude delegate both kinds of work to Revnu, an AI growth agent. SEO (search engine optimization) and content marketing address the ordinary search side. For AI-written answers, the connector offers AEO and GEO, which its listing says are meant to get a business cited in ChatGPT, Claude and Google AI answers. That is the listing's stated aim for the work. Marta can describe her problem to Claude in everyday language, and any content meant for publishing goes to her review queue, where she approves each item herself.